**Decision guide: where to end Claude's access to a repository in Claude Tag**

Taking a repository out of a Claude Tag Bundle's lists doesn't always end Claude's access. This guide covers the Claude Tag API (beta, Claude Enterprise organizations only), where Update Bundle Repositories edits the write access list (`repositories`) and the read-only list (`read_only_repositories`).

**Did the repository turn up as read-only after you removed its write access?** Someone gave it both kinds of access in claude.ai. Send both lists without it.

**Should a whole list go?** Send an empty one: `[]`, or `[]string{}` in Go, or `List.of()` in Java. From the CLI, `--repository '[]'` empties the write access list and `--read-only-repository '[]'` empties the read-only list.

**Can a session still write?** Inspect its other Bundles, including those that Claude Tag manages, like a channel's own Bundle. A single grant of write access is enough, whatever read-only grant sits in another Bundle.

**Does a running session still have the files?** It keeps what it copied earlier.

**Is the access missing from the lists altogether?** Reads skip four kinds:

- A personal account's repositories, which can be write access.
- A GitHub Enterprise host that uses a port other than 443 or is set up twice, which can also be write access.
- A disconnected GitHub organization, which can work and reappear if the connection is restored.
- A repository that the GitHub App stopped reaching, which can work and reappear if the repository comes back.

Go to claude.ai for these, since clearing both lists leaves them in the Bundle. Only the last kind has an API route: adding `owner/*` drops access to that organization's repositories that the GitHub App stopped reaching.